Helping organizations build, deploy, and govern trusted AI agents was the purpose behind Agentforce, which Salesforce launched as one part of its early move into AI. According to Anthropic's case study "Re-engineering how a global enterprise builds itself," the other parts were internal: software development was rebuilt around Claude Code, and Claude was extended to Salesforce teams outside engineering.